Giving a cloud platform client a credential option that its platform doesn't use is an error in the v1 TypeScript SDKs for Claude. `AnthropicGoogleCloud` already enforced this, and the AWS, Bedrock and Foundry clients and `AnthropicVertex` now do too, each throwing an `AnthropicError`. Signing with AWS credentials on an AWS or Bedrock client can be obtained by clearing the key with `apiKey: null`. Code that read a Bedrock key from `client.authToken` in v0 should read `client.apiKey` on `AnthropicBedrock`.